**Q: I inherited a project that uses extended thinking on the Claude API, and I can't find the budget rules in the thinking configuration material. Where should I be looking?**

Look in the extended thinking reference in the Claude Platform docs. Extended thinking has its own rules, and they are documented apart from the general thinking pages on configuration, blocks, tool use, and context and caching. Budget rules are one of five topics covered there. The other four are model support, interleaving, turn structure, and caching. Since model support is on that list, confirm how your project's model is covered while you're there, and use the extended thinking caching rules for this project instead of assuming that the general thinking ones carry over.